Long summaries need room, and under threshold compaction (beta) in the Claude Messages API that room comes from the request's `max_tokens`. A limit that is too low can truncate or remove the summary without an error. The recommended floor is 16,000 for the model known to write long summaries, Claude Opus 5.6 (`claude-opus-5-6`); its `xhigh` and `max` effort levels need 64,000 or more and a streamed response.